A city planning office used an agent to sort thousands of public comments on a zoning proposal, and an analyst asks how the work was divided up. The developer can get that from the agent itself.

With dynamic workflows in Claude Managed Agents (beta), the agent writes a workflow, a program that runs many agents and combines what they return. You can ask the agent for the workflow it wrote. Wait until the run has ended, which `workflow_run.status_ended` reports, and until the session is `idle`. Then send a `user.message` such as:

```text
Print the workflow that you started the run with, word for word, in one code block. Do not start another run.
```

The message makes two requests: print the workflow word for word, and don't start another run.